A real-estate company hosts its home-search assistant on Amazon Bedrock. Buyers return to the same chat for months, and the team wants older turns boiled down automatically. They are choosing between Claude Opus 5.6 and Claude Opus 5.5.

The feature is threshold compaction, which summarizes older context when input tokens reach a trigger. On Amazon Bedrock it is in beta and listed only for the Messages API, with no Managed Agents entry. The supported models are Claude Fable 5.1 and 5, Claude Mythos 5.1 and 5, Claude Opus 5.5, 5, 4.8 and 4.7, Claude Sonnet 5.5 and 5, and Claude Haiku 5.5.

Opus 5.5 appears there and Opus 5.6 doesn't, so Opus 5.5 fits. Requests opt in with a `compact_20260112` edit in `context_management.edits` and the `compact-2026-01-12` beta header. Amazon Bedrock (bedrock-runtime) is a separate platform entry with a different model list.